**Q: I send a second message to Claude through the Messages API and it acts like we never spoke. Is there a session I'm supposed to keep open?**

The Anthropic Messages API is stateless, which means it does not remember earlier turns between calls. To hold a multi-turn conversation, your code has to keep the whole exchange so far and send that full history with every request, including the earlier user messages and Claude's earlier replies. If you send only the newest message, Claude sees only that message. This was the reference answer to a question about multi-turn chat in the evaluation set of the Claude Cookbook guide on retrieval augmented generation, published July 2, 2024, which drew its answers from the Claude documentation.